**Three ways to summarize history: which ones let kept turns hold on to thinking?**

*Model has preserved thinking. I keep the last few turns after summarizing.*

Only one of the three does. On Claude API models with preserved thinking, the result depends on the method:

- **Compaction on demand** (beta; you request the summary): yes, provided you meet the specific conditions for compaction with preserved thinking.
- **Compaction at a token threshold** (beta; the API summarizes at your trigger): no. Strip the thinking from the turns you reinsert, or let the API drop it with `prefix_mismatch_behavior: "drop_block"`.
- **Your own summarizer**: no. The thinking in the kept turns fails the prefix check.

All three can keep the recent turns word for word. The difference concerns only their thinking.